Writing instructions for a subtitle-timing assistant, a developer has so far only "be careful with files". The assistant, on `claude-opus-5-6`, reaches the editor's video folder through a client-side bash tool and does timing math with the Claude API's code execution tool in Anthropic's sandbox. Those are separate environments, and the model can sometimes confuse them.

A system prompt for this arrangement should cover four points: nothing persists across environments, the sandbox is for general computation, client tools are for the user's machine, and results travel only when passed along explicitly.

```text
When multiple code execution environments are available, be aware that:
- Variables, files, and state do NOT persist between different execution environments
- Use the code_execution tool for general-purpose computation in Anthropic's sandboxed environment
- Use client-provided execution tools (e.g., bash) when you need access to the user's local system, files, or data
- If you need to pass results between environments, explicitly include outputs in subsequent tool calls rather than assuming shared state
```